Auto, the beta model router in Claude Enterprise, bills each chat at the standard rate for whichever model it picks. That model is Claude Haiku 5.5, Claude Sonnet 5.5, or Claude Opus 5.5, chosen from the first message of the new chat. Because the charge follows the selected model, the effect of Auto on cost varies by organization.